`scopeId` on the `FileListParams` builder takes a Managed Agents session ID and makes `client.beta().files().list(...)` return the files belonging to that session. The same request adds the beta value `"managed-agents-2026-04-01"` through `.addBeta(...)`. In the Anthropic Java SDK, `FileListParams` is imported from `com.anthropic.models.beta.files`, and the returned page is iterated with `page.autoPager()`.

```java
import com.anthropic.models.beta.files.FileListParams;

var page = client.beta().files().list(FileListParams.builder()
    .scopeId(session.id())
    .addBeta("managed-agents-2026-04-01")
    .build());
for (var entry : page.autoPager()) {
    System.out.println(entry.id() + " " + entry.filename());
}
```